# How to confirm from the runner's log that a proxy is blocking the event stream

Use this procedure when a Claude Code self-hosted runner (self-hosted environments are in public beta on Team and Enterprise plans) accepts a session, Claude never responds to the first message, and you suspect the proxy in front of `api.anthropic.com`. The event stream is the open streaming response that carries a session's messages.

The steps assume Claude Code v2.1.287 or later at the default `--log-level info`. Older runners write these lines later, or never.

1. Let `--startup-timeout-min` run out. Its default is 15 minutes. The runner stops the session and logs a line that contains `no child output for` and ends in `— releasing`.
2. Search for `SDKStartup: SSE`. The matches come after a `finished: interrupted` line, a few lines below the one from step 1. Most carry no timestamp, so a log collector may place them somewhere else.
3. Act on what you find:

| Text in the line | Next step |
| :- | :- |
| `SSE connect failed (no response in 30s)` or `SSE liveness timeout` | Make sure the proxy forwards the request, relays headers and data as they arrive, and keeps the connection up. |
| `SSE connect failed (HTTP` plus a status code | Open the proxy's log. If the proxy replied on its own, allow the request through. |
| `SSE connect failed (` plus other text | The parentheses hold the error. Find the matching connection in the proxy's log. |
| `SSE stream ended by server`, repeatedly | Review the proxy's time limit for long-lived responses. One occurrence is normal. |
| `SSE reconnected after` | This is no evidence that anything reached the session. Look for another of these lines after it. |